**Troubleshooting: empty or shifting numbers in the legacy per-user cost report**

This entry covers `GET /v1/organizations/analytics/user_cost_report`, the legacy Get Per-User Cost endpoint for Claude Enterprise organizations, called with an API key that has the `read:analytics` scope. The endpoint answers from periodic data exports, and the response field `data_refreshed_at` gives the RFC 3339 timestamp of the export that served the request.

**Symptom: `data` is empty.** Look at `data_refreshed_at` first. A null there means that no export covers any part of the range you asked for yet, and `data` is always empty in that case. Try again after a later refresh.

**Symptom: the most recent hours look too cheap.** Anything later than `data_refreshed_at` is incomplete. Treat that timestamp as a watermark, and set the `ending_at` query parameter to it, or to an earlier time, when you want stable results.

**Symptom: polling every few minutes returns nothing new.** The data typically refreshes every 4 hours, so repeated calls between refreshes usually see the same export.

**Symptom: a past day's cost differs from what you saved last week.** This is expected. Late events and reconciliation can revise values until about 7 days after the end of the calendar month in which the usage occurred. Cost for October 1, for example, can keep changing until about November 7. Fetch the month again after that window if you need settled figures.

New integrations should use `GET /v1/organizations/analytics/cost` in the Usage and Cost Analytics API rather than this endpoint.